**I thought progress updates from Claude looked the same whatever `display` was. Am I wrong?**

Yes, the content of progress update blocks follows `thinking.display` in the Messages API, just as reasoning blocks do.

With `"updates"` (beta header `thinking-display-updates-2026-08-18`), they hold summary text while reasoning blocks stay empty. With `"titles"` (beta header `thinking-display-titles-2026-12-01`), each holds one title at most. With `"omitted"`, they are empty.

`"summarized"` is the case to watch. Progress update blocks do carry summary text, but nothing sets that text apart from reasoning, which is summarized as well. When your app needs to show progress on its own, `"updates"` is the value that separates the two.